A market-research product writes a briefing on five competitors. Its Claude agent studies the first company, finishes, and moves to the second, so the analyst waits for five jobs in a row, although none needs another's findings.

Independent subtasks that run one after another are the case for subagents running side by side. A subagent is a separate agent that handles one part of the task. The developer assigns one to each competitor, and each can have its own model and its own effort setting, chosen for the part it handles.

The bill can rise. Each subagent reads its own context, so material common to all five is read five times. Prompt caching doesn't remove that concern, because Claude API requests sent together don't share a cache. The developer compares seconds, quality and cost per task against the sequential version in the same run.